**Q: Python SDK, US-only inference for Claude. Is that a client option, a header, or something inside `messages`?**

It's a top-level argument to `client.messages.create`, alongside `model` and `max_tokens`. The argument is `inference_geo`, which controls where model inference runs for that request, and the value `"us"` restricts it to US-based infrastructure.

```python
client = anthropic.Anthropic()

response = client.messages.create(
    model="claude-opus-5-6",
    max_tokens=1024,
    inference_geo="us",
    messages=[
        {"role": "user", "content": "Suggest three names for a hiking club."}
    ],
)
```

This example uses Claude Opus 5.6. The parameter works on Claude 4.6 and later models, and earlier models return a 400 error when it's included. If your workspace restricts its allowed inference geos, `"us"` has to be on that list.